**Why does my TypeScript tool runner keep sending the same request?**

*Observed.* A loop over the Claude SDK tool runner (beta) in TypeScript makes no progress. The conversation never grows, and each request carries the same messages.

```typescript
for await (const message of runner) {
  runner.setMessagesParams((params) => ({ ...params, max_tokens: 4096 }));
}
```

*Cause.* After each loop body, the runner decides whether to append automatically. With untouched history it adds the assistant message and tool results when there are tool calls, or exits when there are none. In TypeScript, calling `setMessagesParams()` or `pushMessages()` inside the loop declares that you manage state yourself. That iteration's assistant message and tool result are dropped, and the next request goes out with your state. The code above does this on every turn.

*Fix.* Modify state only under a condition. Dropping the message is useful when a response was cut off, because the same turn is then retried with a larger budget:

```typescript
const MAX_TOKEN_CEILING = 8192;

for await (const message of runner) {
  if (message.stop_reason === "max_tokens") {
    const current = runner.params.max_tokens;
    if (current >= MAX_TOKEN_CEILING) break;
    const doubled = Math.min(current * 2, MAX_TOKEN_CEILING);
    runner.setMessagesParams((params) => ({ ...params, max_tokens: doubled }));
  }
}
```

Here `runner.params` exposes the current request parameters, and `break` ends the retries at a ceiling that you pick. All other turns are left to the runner, so it appends and exits as usual.

*Prevention.* Pass `max_iterations` (for example, `max_iterations: 10`) to `client.beta.messages.toolRunner()` to bound the loop. When you take over a turn that should remain in the conversation, append its assistant message and a tool result yourself.